Rate limits apply to background compaction (beta, Claude API) in the ordinary way. The compaction request, which asks for a summary while the conversation keeps going, is counted like any other request and gets no exemption for running in the background. For as long as it is in flight, the application has two requests open at once: the one producing the summary and the one serving the conversation's current turn.